To tell couples apart, the developer of a wedding-planning service starts gluing together labels such as a surname and a wedding date, hoping to attach one to each call the service makes to the Claude API.

Claude Platform already has an identifier for this: the user profile. A user profile stands for one end customer, meaning one customer who uses Claude through your product or platform. The developer creates a profile for each end customer, and Anthropic assigns the profile an ID at creation. That ID is opaque, so none of the details the developer supplied about the customer are contained in it. In place of the home-made label, the service sends the assigned ID with every Claude API request it makes for that customer. Anthropic can then tell that customer's traffic apart from other customers' traffic and from the service's own usage.